An admin screen might show only an index of a Claude Managed Agents (beta) memory store, while an export job needs the text of every document in it. Memory list endpoints serve both cases through a single setting that determines whether each memory's `content` is filled in. Memories are the individual text documents in the store. The setting is the `view` parameter, and its value is either `"basic"` or `"full"`.